**How do I get out of fullscreen mode in Claude Code? And do I have to answer the survey?**

Run `/tui default` to turn off fullscreen rendering, the research preview mode. If you enabled it through the `CLAUDE_CODE_NO_FLICKER` environment variable, unset that variable instead.

The survey is optional. When you switch back with `/tui default`, Claude Code may first ask what made you switch. Type a reason and press `Enter` to send it, or press `Esc` to skip it. Whichever you choose, the CLI relaunches into the classic renderer. Background sessions opened from agent view or `claude attach` are an exception, as they always render fullscreen regardless of the `tui` setting.